**Q: Our team lives in Slack. How do we get Claude in there, and can it see what we've already discussed?**

The product you want is Claude Tag, which brings Claude directly into Slack. It gives you two ways to talk to Claude: chat in the AI assistant header from any channel or conversation, or tag Claude in a thread. As for earlier discussions, that depends on connecting Slack to Claude. When you make that connection, Claude searches your workspace's channels, direct messages and shared files to find the context you need for better responses and research.